**Q: Designing a custom refund tool for Claude Managed Agents with async tools. Should the agent pass the payee and an "approved" flag as inputs?**

Leave both out. In Claude Managed Agents (beta, header `managed-agents-2026-04-01`), async tools let the agent call tools from scripts. When a custom tool takes a risky step, two kinds of data should come from your side. Fill your approval records from the approver, never from anything that the agent sends, which rules out trusting an agent-supplied flag. Take the step's values from your own records as well. For a refund, have the tool accept only the refund's ID, then look up the payee yourself and check your approval record before issuing the payment.